A recruiter's technical assistant is writing an action for the email agent demo in `anthropics/claude-agent-sdk-demos`. It should send a reply, post a note in the chat and leave a log entry. He begins searching for a mail library before checking what his handler is already given.

According to the demo's UI State and Components Specification, `ActionContext`, the second argument of an action handler, already has these members among others:

```typescript
emailAPI: EmailAPI;
callAgent: (options: AgentOptions) => Promise<StructuredOutput>;
notify: (message: string) => void;
log: (message: string, data?: Record<string, unknown>) => void;
sendEmail: (params: SendEmailParams) => Promise<void>;
addUserMessage: (content: string) => void;
addAssistantMessage: (content: string) => void;
```

For his TypeScript handler, `context.sendEmail(params)` covers the reply, `context.addAssistantMessage(content)` covers the note, and `context.log(message, data)` records the entry, with `data` optional. `callAgent` and `sendEmail` return promises, so he awaits them.